Adaptive thinking takes the token budget out of the developer's hands. On Claude Platform, the developer sets none, and Claude determines for each request whether thinking happens at all and how long it runs. The result is that a routine request stays fast while a hard one receives the reasoning it needs. Traffic that blends easy and difficult requests is a good match, and so is agent work, where one step may need careful thought and the next may not.